About a minute is how long it takes for Inference hooks checks to stop after you pause them in a Claude Enterprise organization; any request already in flight finishes under the earlier setting. The settings page remains open to you throughout, which suits work on the AI security server. Such a pause never ends by itself, because only a circuit breaker trip is eligible for automatic recovery. Both starting and ending the pause are done with the **Enforce verdicts** switch.